Mireille runs a zebrafish lab and has picked up AI habits piecemeal from her students, one tip here and one prompt there. She wants something organized that she can finish in a free afternoon. Claude Academy offers AI Fluency for Scientists, a course currently in beta. It is a structured program that teaches scientists how to approach their work in an AI-fluent way, which fits her wish for an ordered path in place of scattered advice. The course has 40 lessons and takes about 3 hours in total. Mireille had hoped to add a credential to her faculty profile, but AI Fluency for Scientists gives no completion badge. She can find it on Claude Academy at academy.claude.com.